**Allium: blockchain data inside Claude**

Allium is a connector listed in the Claude marketplace under the tagline "Query and analyze blockchain data with Allium." Once it is added, a user can query and analyze blockchain data from within Claude. The listing describes the aim as going "from question to analysis in one conversation."

According to the listing, there are three ways to reach data through the connector.

The first is SQL. The connector can find the right table in Allium's schemas and docs, and it can run SQL across 135+ chains. A schema here is the description of how tables and their columns are organized, so finding a table and querying it are both covered.

The second is a set of ready-made metrics, which the listing offers as an alternative to running SQL. These metrics cover four areas: stablecoins, DEXes (decentralized exchanges), lending, and RWAs (real-world assets).

The third is a group of real-time APIs. The listing names four subjects for them:

- token prices
- wallet balances
- holdings P&L (profit and loss)
- Hyperliquid markets

The two lists of four are easy to confuse. Stablecoins, DEXes, lending, and RWAs belong to the ready-made metrics, while prices, balances, holdings P&L, and Hyperliquid markets belong to the real-time APIs. The figure of 135+ chains is attached in the listing to running SQL.